The `output_config` parameter is where a Claude Messages API request states its effort level. With the Anthropic Python SDK, the argument passed to `client.messages.create` looks like this:

```python
output_config={"effort": "low"}
```

On Claude Haiku 5.5 (`claude-haiku-5-5`), effort is the main control for both how fast a response arrives and how much it costs. The value `low` selects the level that is cheapest and fastest on that model.